**My Go line `client := googlecloud.NewClient(...)` is rejected by the compiler. What does the constructor for Claude Models on Google Cloud (Anthropic managed) take and return?**

It takes a context and a config struct, and it returns two values: a `*googlecloud.Client` and an error. A single variable on the left can't receive both. Fetch the module with `go get github.com/anthropics/anthropic-sdk-go/v2`, then write:

```go
import "github.com/anthropics/anthropic-sdk-go/v2/googlecloud"

client, err := googlecloud.NewClient(ctx, googlecloud.ClientConfig{})
if err != nil {
    return err
}
```

This Go client for Claude Models on Google Cloud (Anthropic managed) is in beta. Keep all of your Anthropic SDK imports on the `/v2` path, since combining them with imports from the bare module path doesn't compile.